**The revoke call timed out. Send it again?**

A grant-proposal drafting tool for nonprofits tried to disconnect a charity, and the HTTP call hit its timeout before any reply came back. The developer can't tell whether the disconnect happened and hesitates to resend.

Resending is safe when the request names the `connection_id`. In Linked billing, offered through the beta Claude Platform OAuth service, a revocation posted to `https://auth.claude.com/v1/oauth/revoke` with `connection_id` ends exactly that one connection and no other. If the first attempt never landed, the retry ends the connection and lists it in `revoked_connection_ids`. If the first attempt succeeded, the retry finds nothing left to end and the list comes back empty.

This is the identifier to use whenever it was stored at linking time. The alternative, `user_profile_id`, reaches every connection of the app on that profile.